A prompt that is too large for the available context window does not go unflagged in the Claude apps, and neither does running out of usage. In either case the user is told: one notice concerns the size of what was sent, and the other concerns having reached a usage limit. These notifications come from Claude.